**Questions and answers: Managed Agents approvals, the `ant` CLI and Claude in Chrome transcripts**

*Must I approve every tool call in Claude Managed Agents by hand?*
No. The `auto` permission policy hands the first decision to the server. For each agent tool call or MCP tool call, the server runs it, denies it, or stops and waits for your approval.

*Where do I see what the server decided?*
Read the `evaluation` field, which appears alongside `evaluated_permission` on `agent.tool_use` and `agent.mcp_tool_use` events. It reports how that call was evaluated.

*A call is waiting for approval. Can I answer from my terminal?*
Yes, with `ant beta:sessions connect`, which arrived in `ant` CLI version 1.32.0. It attaches your terminal to the Managed Agents session, and from there you can allow or deny pending tool calls. The same connection lets you follow activity as it happens and send messages.

*What does the `--web` flag change?*
The session opens in the Claude Console's session viewer instead of the terminal. The CLI serves that viewer locally.

*How do I get transcripts of Claude in Chrome sessions?*
Call the Compliance API's local session endpoints. They return these transcripts in beta for Claude Enterprise organizations, and the sessions are marked with `claude_in_chrome` as their `product_surface`.

*Does that require a new kind of key?*
It doesn't. Your existing Compliance Access Key works, with the `read:compliance_user_data` scope.